**When a scripted ultrareview stops before starting**

CI jobs and runs whose output goes to a file leave Claude Code unable to ask a yes-or-no question. This matters for ultrareview, the research preview feature that reviews code in a cloud sandbox, because its `claude ultrareview` subcommand needs the current folder to be trusted first. If the folder is untrusted and the trust question can't be asked, the subcommand exits with code 1 instead of running the review, and the message it gives is `Error: Workspace not trusted`.